**I edited the new `.env` and patched the new `docker-compose.yml`, and now I have to retry the preparation step for a self-hosted Claude Managed Agents upgrade. Will I lose those changes?**

You can, in two ways. The commands that prepare a new release on Docker Compose overwrite the new `.env` and `compose.config.yaml` on every run, so save your edits to those files first and retry in the same terminal.

The `docker-compose.yml` fix depends on what failed:

- **`keep-names.sh` or `cp` failed:** follow the error's instructions, adding database or volume names to the old `.env` only if it asks. Rerun only those two commands, from the old Compose directory. Extracting the archive again would wipe out your fix.
- **`tar` failed:** correct the cause and run all the commands again.